**Where sandbox settings take effect in Claude Code 2.1.359**

Claude Code's sandbox restricts the folders and sites that commands can reach. Version 2.1.359, released January 5, 2027, changed which settings files control it.

The first change concerned scope. `sandbox.enabled` in user settings began to apply in every project. To turn the sandbox off for one project, run `/sandbox` there.

The second concerned the environment variable `CLAUDE_CODE_SUBPROCESS_ENV_SCRUB`. With `CLAUDE_CODE_SUBPROCESS_ENV_SCRUB=1`, Claude Code began ignoring sandbox settings such as `allowUnixSockets` and `httpProxyPort` when they sit in project or local settings. Such keys belong in user settings, in `--settings`, or in managed settings. On Linux, the same variable also began applying the file limits of `sandbox.enabled`, and it applies them even to commands listed in `excludedCommands`. A path that those commands need is allowed with `sandbox.filesystem.allowRead` or `sandbox.filesystem.allowWrite` in user settings.

The third change was marked breaking. `allowManagedPermissionRulesOnly` was extended to cover the sandbox, HTTP hooks included. Where that setting is on, sites are allowed in `sandbox.network.allowedDomains` and folders in `sandbox.filesystem.allowWrite`.

| Need | Setting or command |
|---|---|
| Sandbox off in one project | `/sandbox` in that project |
| A site under `allowManagedPermissionRulesOnly` | `sandbox.network.allowedDomains` |
| A folder under `allowManagedPermissionRulesOnly` | `sandbox.filesystem.allowWrite` |
| A path under the scrub variable on Linux | `sandbox.filesystem.allowRead` or `allowWrite`, in user settings |